**So if I link billing in Major, my Anthropic commitment and all my credits cover everything, Major's fees included?**

No. With linked billing (beta) in Major, the Claude-powered app builder, Anthropic bills you for your Claude usage in Major, provided Anthropic bills your Claude Platform organization directly and you have linked it. You can pay for that usage from an existing Anthropic commitment, or you can pay as you go. Two limits apply. Some credits can't be used, so you shouldn't count on every credit applying. Any subscription that Major charges is also billed separately from the Claude usage.